A garden-planning startup streams seasonal planting plans from Claude into a tool and wants to avoid writing shape checks by hand in both its TypeScript and Python backends.

The tools set `eager_input_streaming`, so the Claude API sends their input unbuffered and unvalidated, and the check has to happen on the client. Two Tool Runner (beta) helpers do it automatically. TypeScript `betaZodTool` validates the parsed input with its Zod schema, and Python `@beta_tool` does so on a function with typed parameters. Neither calls `run` on input that fails.

```python
@beta_tool(eager_input_streaming=True)
def save_plan(garden_name: str, plan: str) -> str:
    """Call this to store a planting plan."""
    ...
```

The Python guarantee applies to functions with typed parameters, so the annotations stay. TypeScript `betaTool()` is different, because it hands `run` whatever was parsed. The runner loop still needs a guard for JSON that cannot be parsed at all.